Why would a request about storage also switch review on? When you take a workspace off a customer-owned bucket through the Admin API in the Enterprise Frontier Safeguards (EFS) beta, Anthropic can turn down the request if Anthropic Human Review would remain off afterward. A detach therefore carries the review setting next to the storage setting. In Python, the value passed as `inference_data_privacy` to `client.beta.organization.workspaces.update`, along with `betas=["efs-2026-10-01"]`, includes the `human_review` entry:

```python
inference_data_privacy = {
    "safeguards_storage": {"type": "internal"},
    "human_review": {"type": "enabled"},
}
```